`client.messages.parse()`, `client.Messages.Create<T>()`, `client.messages().create(params)`, `$client->messages->create()` and `client.Beta.Messages.New` all do the same job in different Claude SDKs: they send a structured outputs request whose JSON schema comes from a type in your language. In order, they belong to TypeScript, C# (a generic overload), Java, PHP and Go. The Go call sits under `Beta` because using a struct as the schema is a beta feature there.